Switching thinking off for a Claude API request in Go depends first on the model. Claude Opus 5.5, Claude Opus 5.6 and Claude Sonnet 5.6 refuse it with a 400, and Claude Opus 5 permits it only when effort is no higher than `high`. Where disabling is allowed, the request's `Thinking` field takes this value:

```go
off := anthropic.ThinkingConfigParamUnion{OfDisabled: &anthropic.ThinkingConfigDisabledParam{}}
```

The Anthropic Go SDK names involved are the union variant `OfDisabled` and the type `ThinkingConfigDisabledParam`.